**Why a working local `curl` does not guarantee an MCP Registry login**

A publisher can download `https://example.com/.well-known/mcp-registry-auth` without trouble from a laptop and still be unable to log in to the official Model Context Protocol (MCP) Registry, which is currently in preview. The two requests start from different places. The local test travels over the publisher's network, while the verification request that counts is sent by the Registry's servers. What matters is whether those servers can reach the file, and they try to do so each time the publisher runs `mcp-publisher login http`.